When a solicitation says "shall," "must," or "will be required to," a bidder who cannot comply is out. Frequent examples include a past performance threshold, a license, capacity for bid, performance and payment bonds, insurance coverage, named key personnel, and a match or cost share. Some cost-reimbursement work also demands a DCAA-adequate accounting system, and facility or personnel clearances take long enough that they often sink a first-time bidder. The go/no-go reference in the grant-rfp-writer skill of Anthropic's Small Business plugin groups these disqualifiers under its second check, mandatory qualifications.